**I deleted the screenshot from turn 5 of 30. Which thinking is now stale?**

On a model with preserved thinking, every thinking block already in the history that comes after that screenshot is invalid, so everything from that point through turn 30. Sending a Claude API request that still includes those blocks can return a 400 error.

On-demand compaction (beta) is the preferred way to shorten a computer use history on these models. When you can't use it, prune several screenshots at a time and drop the invalidated blocks. There is a cost: Claude carries on without that reasoning, and doing so can take more output tokens.